A scheduled task that Claude set up in Cowork may call tools without requesting permission and stop only if something appears unsafe. That behavior comes from the "Automatically approve" mode, which Claude Desktop v2.19675.0 made the default on 2026-10-01 for scheduled tasks that Claude creates for the user. Two conditions limited the change: the organization has to allow the mode, and third-party deployments whose tasks run on the user's own computer were excluded.